# Briefing: the disk locations that the m5-onboard skill uses

The m5-onboard skill in the cwc-makers plugin provisions M5Stack ESP32 devices by downloading firmware, flashing it and installing a bundle of MicroPython apps. Several directories on the host computer take part in that work.

**Firmware cache.** Downloaded firmware is stored at `~/.cache/m5-onboard/`, or at `$XDG_CACHE_HOME/m5-onboard/`. If the directory does not exist, it is created with mode 0700. Each cached file is MD5-verified at the moment it is written and checked again whenever a later run finds it in the cache. Emptying the directory is safe, since the next run downloads the firmware again.

**App bundle.** The script `install_apps.py` accepts `--src buddy` as a shorthand for the bundle. An `M5_BUDDY_DIR` environment variable, when set, takes precedence over everything else. Without it, the script looks for `buddy/device/` in the repo, then `~/Downloads/m5stack/buddy/device`, and finally `~/Desktop/m5stack/buddy/device`. The in-repo directory is where most installs end up. To find it, the script starts from `os.path.realpath(__file__)` and climbs upward from its own location. The clone can therefore live anywhere, and a symlinked skill install at `~/.claude/skills/m5-onboard/` resolves correctly too.

**Microsoft Store Python on Windows.** Some newer Windows 11 machines may already have Python from the Microsoft Store, located under `%LOCALAPPDATA%\Packages\PythonSoftwareFoundation.Python.*\`. The port-discovery script `detect.py` includes that location in its checks. The skill describes this Python as working but quirky in its PATH behavior, and it considers the version from `winget install Python.Python.3.13` more predictable for anyone able to choose.